A freelance web developer, Tunde, looks after WordPress sites for several clients. One needs help with upkeep, another publishes articles, and a third sells goods online. Before he adds a plugin to Claude, he wants to know whether a single one covers all three jobs.

The Wordpress MCP plugin in the Claude marketplace includes three components, and they line up with his clients. The first, wp-admin, is for WordPress site administration. The second, wp-content, manages WordPress content. The third, wp-woocommerce, handles WooCommerce store management. The listing describes each of them as working through the WordPress MCP Adapter.

Tunde can confirm this under "What's included" at claude.com/marketplace/plugins/wordpress-mcp, where all three appear with example requests. The same page has the "Add to Claude" link.